**I expected `agent.thinking` to contain the reasoning text so I could display it, but there's nothing to show. Am I parsing it wrong?**

Your parsing is probably fine. In Claude Managed Agents (beta), `agent.thinking` tells you only that the agent is making forward progress through extended thinking. The thinking content is not part of the event, so use it for something like a progress indicator. What you display as the reply comes from `agent.message`, which holds the agent's response content blocks.

You may also see `agent.thread_context_compacted` among the agent events. That one reports that the conversation history was compacted so that it fits within the context window.